The smb-onboard skill in Anthropic's Small Business plugin normally has Claude interview a business owner with five questions, asked one after another. It allows a shorter version under one condition: the owner signals that they are in a hurry. Claude may then compress the interview to three questions, covering industry, headaches and tools. The skill says those three must never be skipped.